**Every Ruby example I find for Claude Managed Agents creates the agent and environment in code. Is that really how I'm supposed to manage them?**

In-code creation works, but it isn't the recommended route. The recommendation is to define your agents and environments as files, keep those files in version control, and sync them with the `ant` CLI's `ant apply` command.

The Ruby SDK calls `client.beta.agents.create` and `client.beta.environments.create` are there for situations where you must provision programmatically. If that describes you, keep the agent's create call in setup rather than in the request path, because agents are persistent and are created once. Either way, your Ruby application stores the agent ID and passes it to `client.beta.sessions.create` whenever it starts a session.